**I've read the security measures Anthropic publishes for Claude Pro and Max users. If something isn't on that list, can I assume they don't do it?**

No, you can't draw that conclusion. Anthropic says it uses a variety of industry-standard security measures to protect the data of people on its consumer products (such as Claude Free, Pro and Max, and Claude Code used from those accounts), and it presents its published list as "including but not limited to" the items named. The list has two groups. System security includes items such as network segmentation and anti-malware protection. Organizational security includes items such as annual employee training and least privilege access. A measure missing from the list is neither confirmed nor ruled out.